# Questions about credentials in Claude Desktop on 3P

**Where does a Claude API key go?**
With the Anthropic provider, it goes in the managed-configuration string key `inferenceAnthropicApiKey`, labeled **Claude API key** in the app and supported since version 1.8089.0. The Admin Console does not offer this key.

**Can users reach the Claude API without that key being filled in?**
Yes. The **Credential kind** setting, `inferenceCredentialKind`, can be changed so that users sign in through their browser or a helper script supplies the credential.

**Is there a static credential for Amazon Bedrock?**
`inferenceBedrockBearerToken` (**AWS bearer token**, a string, since 1.2581.0) stores a fixed bearer token for inference. It is likewise unavailable in the Admin Console. When the provider supports credentials from a profile or a helper script, use one of those in preference to the static token.

**Do users need the AWS CLI to sign in to AWS?**
They don't need it for in-app sign-in. Setting `inferenceBedrockSsoStartUrl` (**AWS SSO start URL**, since 1.6259.0) enables AWS sign-in within the app. It is one of four keys that are set as a group:

| Key | Value |
| - | - |
| `inferenceBedrockSsoStartUrl` | The AWS SSO start URL |
| `inferenceBedrockSsoRegion` | Home region of IAM Identity Center |
| `inferenceBedrockSsoAccountId` | The AWS account ID (12 digits) that IAM Identity Center assigns to users |
| `inferenceBedrockSsoRoleName` | The permission set that lets users run Claude in that account |

**Which of these keys are ruled out for an Admin Console deployment?**
Both static secrets are: `inferenceAnthropicApiKey` and `inferenceBedrockBearerToken`. `inferenceCredentialKind` and `inferenceBedrockSsoStartUrl` do work with the Admin Console.